A student or researcher with a finished paper and a talk to give often needs to decide what to highlight, what order to tell it in and what to show on screen. Claude, used in Claude.ai, can work through the paper and any accompanying data and return slide outlines plus speaker notes that answer those three questions, leaving the person a structure to build on. Claude Academy teaches this workflow in a roughly 15-minute Education use case titled "Turn research into presentations."